Before committing to any application code, Amara, a QA analyst at a travel company, wants one command she can paste into a terminal to see what a running agent session is emitting.

For a Claude Managed Agents session on Amazon Bedrock, the beta Stream Events endpoint gives her that view, and a single curl command is enough:

```bash
curl https://bedrock.$AWS_REGION.amazonaws.com/anthropic/v1/sessions/$SESSION_ID/events/stream \
    -H 'anthropic-version: 2026-10-21' \
    -H 'anthropic-beta: managed-agents-2026-04-01' \
    --aws-sigv4 "aws:amz:$AWS_REGION:bedrock" \
    --user "$AWS_ACCESS_KEY_ID:$AWS_SECRET_ACCESS_KEY" \
    -H "x-amz-security-token: $AWS_SESSION_TOKEN"
```

She fills in five variables: the region, the session ID, the access key ID, the secret access key and the session token. The first two headers set the version and beta values. The `--aws-sigv4` option signs the request with AWS Signature Version 4 for the `bedrock` service. The session's events come back as server-sent events.